However many tools Claude requests in a single beta response, Java code can answer them all in one expression. The Anthropic Java SDK pattern streams the content blocks of the `BetaMessage`, passes over blocks that aren't tool calls, and builds a result carrying each call's ID plus the output of an application-written method, named `callTool` here. What comes out is the list of `BetaContentBlockParam` values known as `toolResults`.

```java
List<BetaContentBlockParam> toolResults = response.content().stream()
    .flatMap(contentBlock -> contentBlock.toolUse().stream())
    .map(toolUseBlock -> BetaContentBlockParam.ofToolResult(
        BetaToolResultBlockParam.builder()
            .toolUseId(toolUseBlock.id())
            .contentAsJson(callTool(toolUseBlock))
            .build()))
    .toList();
```